Payroll at a staffing agency runs from the 26th to the 25th, and the developer of its budgeting tool assumed that recruiters' Claude allowances would refresh on the same cycle. They do not. In the Spend Limits API for Claude Enterprise, `period` is the recurring window over which a limit is enforced, and `monthly` is the only supported value. Monthly spend resets at 00:00 UTC on the first of each calendar month, so `period_to_date_spend` counts from that moment rather than from the 26th. The tool should still treat `period` as an open set, so that an unfamiliar value does not break it. The developer should also avoid posting `period_to_date_spend` to a ledger. It might read `"0"` when the spend reading is temporarily unavailable, which makes it informational rather than transactional.